A warehouse worker reports months of slurs on his shift, and the company's employment counsel does not yet know whether a manager or a peer was responsible. That question shapes the analysis. The claim-chart skill's element templates in Anthropic's claude-for-legal repository base Title VII hostile work environment on *Harris v. Forklift Systems, Inc.*, 510 U.S. 17 (1993), with five baseline elements.

They are membership in a protected class; unwelcome harassment; harassment based on a protected characteristic; harassment sufficiently severe or pervasive to alter the conditions of employment and create an abusive working environment; and employer liability. The last depends on who the harasser was. The template points to *Faragher/Ellerth* for a supervisor and to *Vance v. Ball State University*, 570 U.S. 421 (2013), for a coworker. Counsel identifies the harasser's role, then confirms the list against the controlling pattern instruction before mapping.